Streaming live media out of Zoom Video SDK sessions with Realtime Media Streams (RTMS) calls for different credentials and events than meetings do. The credentials are the SDK Key and SDK Secret; the OAuth Client ID/Secret is the wrong pair here. The events to add are `session.rtms_started` and `session.rtms_stopped`. Per the Zoom plugin's `zoom-rtms` skill in anthropics/knowledge-work-plugins, the app type to choose under Develop -> Build App at marketplace.zoom.us is Video SDK App.